Drawing a data-flow diagram for a textbook-digitizing pipeline, a developer shades the whole workspace one color to mean "zero retention." The pipeline makes Messages API calls, uploads scans through the Files API and collects overnight results from the Batch API.

The workspace uses Enterprise Frontier Safeguards (EFS), the beta Zero Data Retention option for eligible organizations, and the single color overstates its reach. EFS covers requests to the Messages API in a workspace configured for it, whichever model they call. Data that Claude Platform features store for their own use falls outside it, and this holds even when the feature is used within a Messages API request.

On the diagram, the Files API uploads and the Batch API results need a second color. Code execution containers and Claude Managed Agents sessions are further examples of data that EFS does not cover, should the pipeline add them later.